**A customer's credit ran out partway through a response that involved a web search. They're asking whether they get charged for the broken answer, and I'm wondering if it lands on us. Who pays?**

Under linked billing on the Claude API (beta), where your OAuth app bills requests to a customer's Claude organization, nobody pays for a reply cut by `linked_organization_billing_unavailable`. That covers both you and the customer.

Completed steps are treated differently. If the request had finished a step before the cut, such as Claude's turn before a web search, the customer pays for that step. In your case, that earlier turn is charged to them and the interrupted reply is free.